Finding out which Claude Academy course an enrollment belongs to means reading either an ID or a title. The ID starts with `acco_`, as in `acco_tk9do23ky8ac`, and is stored in `course_id`. The current English title, such as "Claude Code 101", is stored in `course_title`, which is null for a course the organization is no longer offered. Both fields come from the Claude API's beta List Academy Enrollments endpoint, which Claude Enterprise organizations call with an Admin API key scoped to `read:academy`. Claude Platform (Claude Console) organizations lack access, as do organizations with HIPAA readiness enabled.